# Self-test: which traffic leaves from Anthropic's servers?

Some traffic in Claude Managed Agents (beta) starts in the sandbox, and some starts on Anthropic's servers. These questions test which control applies to each kind.

**Q1. An agent uses a self-hosted sandbox. Where are limits on the sandbox's own traffic set?**
In your firewall. `limited` networking and its `allowed_hosts` list apply to cloud environments, so the firewall has to supply the equivalent.

**Q2. That firewall blocks a domain. Does this stop `web_fetch` from reading it?**
No. Both web tools, search and fetch, execute on Anthropic's servers and are unaffected by the firewall. Their domain lists are the way to restrict them.

**Q3. Does the same firewall restrict the agent's MCP servers?**
It does not. The servers an agent declares need a review, along with any that your application sets for a session.

**Q4. In a `limited` cloud environment, which hosts does `allow_mcp_servers` open to code in the sandbox?**
None. Managed Agents connects to MCP servers from Anthropic's side. The setting is off by default, and `false` is the recommended value.

**Q5. With it off, how does an agent get a trusted MCP server, and at what cost?**
Put the server's host in `allowed_hosts`, provided you operate or trust it. The cost is that sandbox code can then reach that host too.

**Q6. The host was never listed. When does the problem show up?**
At session creation, where a check rejects the request. It also surfaces when a session update changes `mcp_servers` (Java, PHP: `mcpServers`; C#: `McpServers`; Go: `MCPServers`), since that update runs the identical check.